**What a business can draw on today**

Handling a wide range of tasks, keeping a conversation flowing, and linking up with tools outside the AI itself are abilities that a small business can put to work now. Versatility across tasks, conversational flow and connection to external tools are counted among the present strengths of generative AI, the content-creating category that covers large language models such as Anthropic's Claude.